When Claude is asked for a summary through compaction on demand (beta, supported models only) on Amazon Bedrock's InvokeModel API, the response contains a single content block of the `compaction` kind. Follow-up calls that carry this block forward have a requirement that is easy to miss. Each of them must repeat the beta used to request the summary, whose name is `compact-2026-09-04`.